**I expected Claude Code to save rules like `Bash(ls:*)` when I pick "Yes, and don't ask again". My saved rule has a space and a star instead. Did something go wrong?**

Nothing went wrong. When you select "Yes, and don't ask again" for a command prefix, the Claude Code permission dialog writes the space-separated wildcard form, such as `Bash(ls *)`, and not the `:*` form. The two are equivalent at the end of a pattern, so `Bash(ls *)` matches the same commands as `Bash(ls:*)`.

For Bash commands the approval is permanent per repository and command. Claude Code normally saves it to `.claude/settings.local.json` at the git repository root, though in some cases, such as outside a git repository or on Windows, it doesn't use the repository root.